While drafting a dependency risk review, an IT administrator at a publishing house reaches the hardest question about the Model Context Protocol (MCP): if every top leader of the project were gone at once, who would be in charge, and for how long?

SEP-2085 (created 2025-12-05, Final) covers this case. When no Lead Maintainers remain, the Core Maintainers must appoint a successor by majority vote within 30 days. Until a new Lead Maintainer is appointed, the project operates by two-thirds vote of the Core Maintainers.

The administrator should record the two thresholds separately, since they are easy to mix up. A majority of Core Maintainers picks the new Lead Maintainer, while running the project in the interim takes a two-thirds vote. The review should also note that SEP-2085 preserves the design as accepted and does not reflect later changes.